**Q: `@Claude connect` says "…installation is out of date". No pairing code. Fix?**

A Slack admin needs to approve the Claude app's update or reinstall the app, then send `@Claude connect` again to get the Claude Tag pairing code, which links the Slack workspace to your Claude organization. The message appears because Claude needs a Slack permission that wasn't part of the app when your workspace approved it. To reinstall, click the **reinstalls the Claude app** link in Claude's reply, or open `https://claude.com/claude-for-slack` and click **Add to Slack**, then approve Slack's consent screen. Don't uninstall first. The new install goes over the existing app, so your settings carry over.